**Python SDK, Message Batches: which types do I import, and from where?**

Two types, from two modules. `MessageCreateParamsNonStreaming` lives in `anthropic.types.message_create_params` and holds the Messages API parameters. `Request` lives in `anthropic.types.messages.batch_create_params` and pairs those parameters with a `custom_id`, the unique label for that request. Wrap each message in a `Request`, then hand the list to `client.messages.batches.create` on an `anthropic.Anthropic()` client:

```python
import anthropic
from anthropic.types.message_create_params import MessageCreateParamsNonStreaming
from anthropic.types.messages.batch_create_params import Request

client = anthropic.Anthropic()

message_batch = client.messages.batches.create(
    requests=[
        Request(
            custom_id="my-second-request",
            params=MessageCreateParamsNonStreaming(
                model="claude-opus-5-6",
                max_tokens=1024,
                messages=[{"role": "user", "content": "Hi again, friend"}],
            ),
        ),
    ]
)

print(message_batch)
```

This submits one request to Claude Opus 5.6. To batch more messages, add further `Request` objects to the `requests` list, each with its own `custom_id`.